The `url` field of a `url` marketplace source in Claude Code holds a direct link to a plugin marketplace's `marketplace.json` file. A marketplace source is the object that tells Claude Code where to fetch that file from. With this type, Claude Code downloads the linked file and nothing else. As a result, the plugins listed in that marketplace can't use relative-path plugin sources, which resolve from the marketplace root directory.

```json
{ "source": "url", "url": "https://example.com/marketplace.json" }
```